**Should my prompt tell Claude exactly which file to `view` first when I enable the text editor tool?**

You don't need to script that. The opening Messages API request needs two ingredients: the text editor tool, and a user prompt that might require examining or modifying files. An ordinary request like "Can you fix the syntax error in my code?" is a suitable start.

From there, Claude assesses what it needs to look at and uses the `view` command to read a file or list a directory. That choice arrives in the API response as a `tool_use` content block for your application to run. A prompt can also mention a file naturally, as in "There's a syntax error in my primes.py file. Can you help me fix it?"